**I've written my own agent loop for a few projects and I'm tired of it. Can Anthropic run that part for me?**

Yes, with Claude Managed Agents, which is now in beta. It runs the agent loop and the tools for you. That is the contrast with the Messages API, the other of the two ways to build with Claude, where you write each request and any agent loop yourself.

Claude Managed Agents also reads files you upload and comes with prompt caching and compaction built in. The Claude Academy course on giving Claude the right context teaches with the Messages API, so its lessons follow the approach in which you write the loop.